**Q: My script for Claude Managed Agents stops reading the moment it gets any idle event, and some jobs end half done. What am I missing?**

You are skipping the `stop_reason` check. A `session.status_idle` event ends the loop only when its `stop_reason` is something other than `requires_action`. When it is `requires_action`, stay in the loop and keep handling events.

There are exactly two exit conditions:

- a `session.status_terminated` event
- a `session.status_idle` event with any `stop_reason` except `requires_action`

Among the idle reasons that end the loop, `budget_reached` is special. You break on it, but it is not terminal: only changing or removing the session's budget resumes it.